After telling Claude for Outlook to forget her writing habits, Amara, a grant writer, looks in the Instructions field and still sees a block describing how she likes drafts written. She recalls typing an extra line into the middle of that block.

That edit explains it. "Delete what Claude has learned about my writing", under "Writing style" in the add-in's settings, removes the draft preferences summary from the Instructions field. It leaves the summary in place if its marker lines or its opening words have been edited, or if a line has been added between them.

A second block is handled differently. Versions from April 13 to 17, 2026 added a writing-style note to the same field. The button removes that note along with anything else between the note's marker lines, so text Amara placed there goes too.